Reading the list of plugins shouldn't be forbidden, a robotics startup's developer reasons, yet his request to the Claude Tag API returns `403`. The API is in beta and open to Claude Enterprise organizations only.

He should look first for `error.details.error_code`. A `403` with a code comes from the kind of key, its scopes, or a change that the organization can't make.

With no code, two causes are worth checking:

* **The request came from a Claude sandbox with restricted network access.** Send it from outside the sandbox.
* **The organization uses a customer-managed encryption key (CMEK).** Any request for the repositories, plugins, credentials or domain entries of a Claude Tag Bundle can then return `403`, even a read. The Anthropic account team can say which restrictions on Bundle changes apply.

His plugin list belongs to a Bundle, so CMEK could explain a refused read.